**Fable usage-credits consent for the advisor**

The usage-credits consent is an agreement to bill Fable usage to usage credits, which is how some plans bill Fable in Claude Code. Fable acting as the advisor, the second model Claude consults in the deprecated advisor tool, bills the same way. An account that requires the consent has to accept it before using Fable in that role. Run this command and choose to continue on Fable:

```
/model fable
```

Claude Code records the consent and also saves Fable as the selected model. Fable can then be selected as the advisor.